# Anatomy and Launch of an MCPB Bundle

The MCPB format solves an installation problem for local MCP servers. It ships the server with its runtime, so a user installs one file and needs no Node, Python or other toolchain. The build-mcpb skill, part of the mcp-server-dev plugin in the anthropics/claude-plugins-official repository, calls this the sanctioned way to distribute a local MCP server.

## What the file holds

A bundle carries the `.mcpb` extension and is a zip archive. The skill's example, `my-server.mcpb`, has three items at its top level:

- `manifest.json` records the server's identity, entry point, config schema and compatibility.
- `server/` holds the MCP server code, such as `index.js`, along with its dependencies, either bundled in `node_modules/` or vendored.
- `icon.png` is the icon file.

## How it starts

The host, meaning the application that runs the bundle, begins by reading `manifest.json`. It launches `server.mcp_config.command` as a stdio MCP server and pipes messages to it. Seen from the server's code, this is identical to running as a local stdio server. The tool logic contains nothing specific to MCPB, and packaging is the only difference.

One manifest field is easy to misread. `server.type` accepts `node`, `python` or `binary`, yet it is informational and does not control the launch. What gets started is decided by `mcp_config`, as in this excerpt from the skill's example manifest:

```json
"server": {
  "type": "node",
  "entry_point": "server/index.js",
  "mcp_config": {
    "command": "node",
    "args": ["${__dirname}/server/index.js"]
  }
}
```

Here `"type": "node"` labels the server, while the `command` and `args` inside `mcp_config` are what the host spawns.